The spoken holding phrase is an application-side technique for voice products that use the Claude API. When a tool call starts, the application says something short aloud so the caller hears speech during the gap. It plays the same role that a status line naming the current tool plays on a screen. The phrase comes from the application and is separate from the thinking configuration's `display` field. It changes how long the wait feels more than how long it is.